OpenTelemetry tracing in the Anthropic Java SDK produces a span for every request that the SDK sends to the Claude API. It depends on one condition: the Java application must register an OpenTelemetry tracer provider. Once a provider is registered, each outgoing SDK request gets its own span, and those spans can be sent on to the observability platform that the application uses.